**Postmortem: a marketplace health check that reported false success**

*Background.* A platform team at a Claude Enterprise organization polled `GET /v1/organizations/plugin_marketplaces/{marketplace_id}` in the Plugins API to watch its plugin marketplaces. A synchronized marketplace reads plugins from a connected Git repository. The check marked a marketplace healthy whenever `last_sync_ended_at` held a recent time.

*What went wrong.* That field records when the most recent attempt finished, whether it worked or failed, so a series of failing attempts kept refreshing it. A newly connected repository passed too: until its first synchronization, the field carries the marketplace's creation time.

*Second error.* The team's report labeled `last_sync_read_sha` as the "deployed commit". It is only the commit that the last synchronization read, and the versions served to members may have come from a different one.

*Corrections.*

1. Health now comes from `sync_status`, the outcome of the latest synchronization. The check passes on `success`, waits on `in_progress`, and alerts on `failed_content`, `failed_transient`, `failed_auth` and `failed_limits`. A `null` means that no attempt has been made yet.
2. Marketplaces with `source` `manual` are excluded. They are never synchronized, so their `sync_status` stays `null` permanently. A marketplace that is not synchronized also has `null` in `last_sync_ended_at` and `last_sync_read_sha`.
3. Lookup errors are reported apart from sync failures. A `400` points to an ID in the configuration that lacks the `marketplace_` prefix. A `404` means a prefixed ID that resolves to nothing or that belongs to another organization, and the status code does not say which.

The check runs with an Enterprise Admin API key that has the `read:plugins` scope.